**Legacy ZDR, cloud platforms, and the Claude Opus 5.6 retention rule**

Legacy ZDR (ZDR stands for zero data retention) is one of two situations that call for a retention check before switching to Claude Opus 5.6; using a cloud platform is the other. In both cases the organization should find out whether it needs to turn retention on. The reason is that Claude Opus 5.6 requires 30-day data retention, and only organizations eligible to use this model with ZDR are exempt. Claude Opus 5.5 imposes no such requirement.